**Scalar types in a Claude Desktop on 3P profile or registry policy**

Scalar configuration keys for Claude Desktop on third-party (3P) are written as strings in a macOS profile or Windows registry policy:

- string: a plain string, such as `vertex`
- enum: a plain string chosen from the values listed in the key's configuration reference entry, such as `gateway`
- boolean: `"true"` or `"false"`, or `1` / `0`
- integer: a decimal string, such as `"3600"`
- number: a decimal string, such as `"0.85"`